**Q: Some turns in my session weren't sent by my application at all. Is there a way to see what started a given turn?**

Check the `origin` field. Version 0.2.137 of the Claude Agent SDK for Python added `origin: MessageOrigin | None` to both `UserMessage` and `ResultMessage`, and it shows why a turn was initiated. Prompts that your application submitted are identified as `"human"`. That separates them from background-task notifications, scheduled triggers, peer messages and other turns injected into the session. The field's type allows `None`, so handle that value too. The release also exported three related types: `MessageOrigin`, `MessageOriginKind` and `TaskNotificationOriginSubkind`.